**Q: A teammate told me the techniques in the Code with Claude session "Getting more out of the Claude Platform" are meant as one set for getting more out of the tokens an agent uses. Did I understand her correctly?**

You did. The session covers five techniques: prompt caching, tool search, programmatic tool calling, compaction and the advisor strategy. Anthropic's description groups them this way: "Together, they're a set of patterns you can apply to your agents today to get more from every token." Within that set, the description assigns tool search, programmatic tool calling and compaction to keeping context lean for long-running agents, and the advisor strategy to a cost-effective intelligence boost. It also says live demos show what great prompt caching looks like.